**Q: I opened Claude Code this morning and got "Remote managed settings failed to load." I never set up anything remote. What is this?**

That warning concerns server-managed settings, which your organization's administrator maintains on a server and Claude Code fetches for your session. Claude Code shows it when your session is eligible for those settings and one of two things went wrong: it couldn't fetch them, or the server returned settings that it couldn't apply. The warning appears in interactive sessions and in the Code tab of Claude Desktop. The line includes a cause in parentheses that says what failed, and the rest of it says whether the session is running on a cached policy or with no remote policy at all.